**`encodeUUID` and `encode_uuid`**

`encodeUUID` (JavaScript) and `encode_uuid` (Python) are helper functions in the Zoom Plugin's API Architecture reference. Each URL-encodes a Zoom meeting UUID twice when it starts with `/` or contains `//`, and once otherwise. The Python version relies on `quote` from `urllib.parse` with `safe=''`.

```javascript
function encodeUUID(uuid) {
  if (uuid.startsWith('/') || uuid.includes('//')) {
    return encodeURIComponent(encodeURIComponent(uuid));
  }
  return encodeURIComponent(uuid);
}
```

```python
from urllib.parse import quote

def encode_uuid(uuid_str):
    if uuid_str.startswith('/') or '//' in uuid_str:
        return quote(quote(uuid_str, safe=''), safe='')
    return quote(uuid_str, safe='')
```